**Four reasons to pick server-side fallback**

Server-side fallback, the beta option that makes the Claude Messages API retry a refused request on another model, suits four situations:

1. One request should yield an answer, even when the first model declines.
2. The developer doesn't want to maintain a current list of fallback models.
3. The developer has tested a particular model and wants that one to take over.
4. The app reaches the API over plain HTTP, or is written in a language with no SDK.

Requests need the `server-side-fallback-2026-07-01` beta.